**The `data` array in `usage_report` responses**

`data` in the response of `GET /v1/organizations/analytics/usage_report` is a list of time buckets, ordered oldest first. Every bucket has three fields: `starting_at` (inclusive start), `ending_at` (exclusive end) and `results`, an array of usage rows. A bucket with no usage still appears, with an empty list:

```json
{
  "ending_at": "2026-09-02T00:00:00Z",
  "results": [],
  "starting_at": "2026-09-01T00:00:00Z"
}
```

This Claude API endpoint is a legacy report for Claude Enterprise organizations and needs the `read:analytics` scope; new integrations should use `GET /v1/organizations/analytics/usage`.